An application often mixes two kinds of Claude API calls: replies that a person is watching for, and background jobs whose results get read later. The first kind belongs on the interactive path. The second kind can be served at half the token price without losing quality, provided that results may take up to 24 hours. Every call of that second kind should go to the Batch API.